# Decision guide: availability, analytics and routing responses in Zoom Scheduler

This guide matches a need to an operation in the Zoom Scheduler API, using the inventory in `references/scheduler.md`. That file belongs to the rest-api skill of the Zoom plugin for Claude, in anthropics/knowledge-work-plugins. The names in parentheses are operation IDs, the identifiers given to each operation.

**When the need concerns availability in general,** use the collection path `/scheduler/availability`. GET lists availability (`list_availability`), and POST inserts it (`insert_availability`).

**When an `availabilityId` is already known,** use `/scheduler/availability/{availabilityId}`. The method decides the action: GET reads the item (`get_availability`), PATCH patches it (`patch_availability`), and DELETE removes it (`delete_availability`). These three and the two collection operations make up the five operations of the availability tag, the label under which they are grouped.

**When the need is an analytics report,** the operation is GET `/scheduler/analytics` (`report_analytics`).

**When the need is a response to a routing form,** the Routing Forms tag offers GET `/scheduler/routing/forms/{formId}/response/{responseId}` (`Getroutingresponse`). The path takes two identifiers, one for the form and one for the response, and the segment between them is the singular `response`.

**When deciding which file to consult,** the kind of question matters. The Scheduler reference says to use it for endpoint discovery and inventory, so a question about which path exists or how it is spelled goes there. A question about orchestration patterns goes to the rest-api skill's `examples/` folder, which the reference says is not the canonical source of path names.